**Decision guide: using AGENTS.md when a CLAUDE.md is in the way (Claude Code)**

Claude Code can take project instructions from `CLAUDE.md` or from a repository's `AGENTS.md`. The default favors the first: `AGENTS.md` is read only if the working directory and the directories above it hold no `CLAUDE.md`, `.claude/CLAUDE.md`, or `CLAUDE.local.md`. The user-level `~/.claude/CLAUDE.md` is the exception and doesn't block anything. Open the settings panel by typing `/config` in a terminal session, find **Project instructions**, and choose from the cases below.

| Situation | What to do |
| :- | :- |
| No project-path CLAUDE file exists, yet `AGENTS.md` isn't loading | Make sure **Project instructions** is neither `claude-md` nor `managed-only`. |
| A CLAUDE file exists and you can change the setting | Set **Project instructions** to `claude-md-and-agents-md`, so that the CLAUDE file no longer takes the place of `AGENTS.md`. |
| You want to keep the `CLAUDE.md` you found | Add a `CLAUDE.md` next to `AGENTS.md` that imports it. |
| **Project instructions** is missing from the panel | The session can't load `AGENTS.md`, so use the importing `CLAUDE.md`. |

An import is an `@path` reference inside a `CLAUDE.md`, and the imported file loads with the `CLAUDE.md` that imports it. A file placed beside `AGENTS.md` can import it with one line:

```markdown
@AGENTS.md
```

The import route covers two cases that are easy to confuse: a team that wants to keep its existing `CLAUDE.md`, and a session that cannot load `AGENTS.md` directly.